Artifacts in Claude can read from and write to a user's connected apps once a Team or Enterprise Owner allows it. The place to do so is Organization settings > Capabilities rather than the Artifacts page: under Visuals, turn on Enable artifact connectors. An admin hoping to permit some apps and block others has no such option, since the choice is on or off organization-wide.